`BetaAPIKey` is the object that the Claude API's Disable API Key endpoint returns. It describes the API key through eleven fields: `type`, `id`, `created_at`, `created_by`, `expires_at`, `key_type`, `name`, `partial_key_hint`, `principal`, `scope` and `status`. The `type` field is always `"api_key"`. Disable API Key is a beta organization endpoint, called with `POST /v1/organizations/api_keys/{api_key_id}/disable`.